Between meetings, an in-house commercial lawyer realizes that one of his team's standard contract positions is out of date. He cannot recall the exact command name and wonders whether ordinary wording would point to the right tool.

In the commercial-legal plugin from Anthropic's claude-for-legal repository, the `customize` skill lists the phrases that call for it. Its description says to use it when the user says "change my [thing]", "update my profile", "edit my playbook", "tune my config", or "customize". His request to "edit my playbook" is one of those phrases.

The skill offers guided changes to the practice profile, the record of a team's contract positions and preferences that the plugin's cold-start interview creates, so he can adjust one item without repeating that interview. He can also type `/commercial-legal:customize` directly.